`/tui` is a command added in Claude Code 2.1.110, along with a `tui` setting. Running it with the `fullscreen` argument switches to flicker-free rendering in the same conversation. That version also added the `autoScrollEnabled` config, which can disable conversation auto-scroll in fullscreen mode.

```
/tui fullscreen
```